Priya builds a booking helper for a chain of climbing gyms. In testing, she tells Claude that her party has six people, and in the next request she asks which room fits her group. The answer shows no sign of the six people. She searches her code for a bug that might be wiping Claude's memory between calls.

There is no such bug. The Anthropic API and Claude do not store conversation history or messages. Every API request is completely independent and carries no memory of previous exchanges, so the second call never saw the party size. For the booking helper to remember it, Priya's application has to keep the earlier messages itself and include them, together with the new question, in each request that it sends to Claude.